Four items go into the summary that a user sees with a brand discovery report: how many sources were found and analyzed in total, which key brand elements were discovered, whether any sources conflict, and which open questions need team input. Claude is instructed to present it when the discover-brand agent returns, under the discover-brand skill of Tribe AI's Brand Voice plugin for Claude Cowork.